An IT administrator at a large retailer finds that every developer has set up the company's coding agent differently, and that some projects connect to outside tools nobody approved. She needs one set of rules that a personal or project setup cannot override. Claude Code supports this through enterprise managed policy settings. With them, admins can push out configurations and permitted MCP tools to all users, where MCP is the Model Context Protocol, the open standard for connecting AI models with external data sources and tools. These managed settings take precedence over user and project settings, so her choices apply where the settings conflict. Anthropic's guide "Scaling agentic coding across your organization" says this centralized approach transforms Claude Code "from a powerful but potentially inconsistent individual tool into a governed, enterprise-ready development platform."